**What is the ClickHouse Best Practices plugin for Claude?**

ClickHouse Best Practices is a plugin offered in Claude's marketplace. Its listing sums it up as "28 best practice rules for ClickHouse schema design, query optimization, and data ingestion — prioritized by impact". That gives it three subject areas: how ClickHouse schemas are designed, how queries are optimized, and how data is ingested. The rules are ordered by impact. The figure of 28 comes from the plugin's own headline description in the marketplace. The listing also has an "Add to Claude" link and a list of included skills, among them clickhouse-best-practices and clickhouse-architecture-advisor.